**How do I see how many tokens a Claude call actually used in Python?**

The response object carries this information. In the Anthropic Python SDK, the message returned by `client.messages.create()` has a `usage` property with the exact token usage for that request:

```python
from anthropic import Anthropic

client = Anthropic()

message = client.messages.create(
    max_tokens=1024,
    messages=[{"role": "user", "content": "Hello, Claude"}],
    model="claude-opus-5-6",
)
print(message.usage)
# Example of the format: Usage(input_tokens=25, output_tokens=13)
```

The printed `Usage` object shows `input_tokens` and `output_tokens`, and the numbers depend on the request. Because `usage` arrives with the response, it describes a request that has already run. For a count ahead of time, use `client.messages.count_tokens()`.